Commenting on a real news item, article or resource on LinkedIn calls for keeping the linked item's facts separate from the author's analysis and checking where the link actually goes. The skill that drafts commentary on those terms is `linkedin-link-commentary-post`, part of the LinkedIn Posts Skills - Automations.app plugin on the Claude marketplace.